Trivia nights at a chain of pubs are run from a small Ruby app, and the host is tired of writing forty questions a week. His developer friend wants to add a script that asks Claude for a fresh round on any theme.

The Anthropic Ruby SDK, the client library for the Claude API, is the `anthropic` gem on RubyGems. This command adds it to the project:

```bash
bundle add anthropic
```

The script requires the gem, builds a client and sends one user message:

```ruby
require "anthropic"

client = Anthropic::Client.new
message = client.messages.create(
  model: Anthropic::Model::CLAUDE_OPUS_5_6,
  max_tokens: 1024,
  messages: [{ role: "user", content: "Write five trivia questions about rivers." }]
)
puts(message.content)
```

`Anthropic::Client.new` creates the client, and the constant `Anthropic::Model::CLAUDE_OPUS_5_6` selects Claude Opus 5.6. `max_tokens` and `messages` are passed as keyword arguments, and the questions come back in `message.content`.